Spark, a Claude marketplace plugin that connects Claude to an email inbox, includes a group of reading and searching features. With it Claude can browse and search emails and list folders. It can read full threads, including message bodies and attachments. Beyond mail, Claude can look up contacts and review meeting transcripts. The listing groups these abilities under "Read and search your workspace."